A logistics company reaches Claude through three routes: its dispatch tool uses the Claude API, its warehouse app uses Claude Platform on AWS, and its route planner uses Claude Models on Google Cloud (Anthropic managed). The platform lead wants to automate handling of the reviews that Anthropic sends, and wonders whether every route supports that.

All three do. The Safety Cases API, which lists, reads, and responds to the Safety Cases that Anthropic sends, is in beta on each of those platforms. It belongs to Enterprise Frontier Safeguards, which is itself in beta and available under the organization's agreement with Anthropic, such as the Commercial Terms of Service and the Service Specific Terms.

The first step is the same everywhere: turn on the Compliance API if it is off, because the Safety Cases API is part of it. Credentials and permissions then differ by platform.